# Finding Claude Code skills that never run

Some skills sit in Claude's skill listing without ever being invoked, and plugin skills can be among them. Claude Code can point these out, together with the cost of every skill and its frequency of use. In an interactive session the results appear on the **Stats** tab of the `/plugin` manager. The command that produces them, typed at the Claude Code prompt, is this one:

```text
/skill-doctor
```